Setting up keyless Claude API access for a gardening Q&A app, a developer fills in only the intended recipient of the token as the test for letting it in, and leaves the other matching options empty.

That configuration is incomplete. A federation rule in Workload Identity Federation decides which incoming JWTs may act as a service account, and it needs at least one of these three matchers:

- `subject_prefix`, an exact subject such as `system:serviceaccount:prod:worker`, or a prefix match with a trailing `*`;
- `claims`, a map of exact claim values;
- `condition`, a Common Expression Language (CEL) expression for complex logic.

An exact `audience` may be combined with any of them, but it does not meet the requirement alone. The developer keeps `audience` and adds a `subject_prefix` for the app's workload. Both must then pass for Anthropic to accept the JWT.